Session budgets in Claude Managed Agents (beta) are hard dollar caps on a session's spend, enforced at public list rates. The amount is expressed in cents, so "500" means $5. While the session works, the platform keeps pricing its consumption continuously. After the list cost has reached the cap, each thread is paused before it makes its next model request. A budget is the recommended way to enforce a spend limit, in place of writing code that polls usage and stops the session.